A digital-humanities project plans to load about 700,000 words of historical newspapers into a single request. The developer remembers that a million tokens holds around three quarters of a million words and concludes that a 1M-token window is enough.

That memory fits older Claude models only. Models released before Claude Opus 4.7 fit about 750k words into 1M tokens. The current tokenizer, which arrived with Claude Opus 4.7, splits text so that 1M tokens covers roughly 555k words, or about 2.5M Unicode characters.

On a model using the current tokenizer, 700,000 words is well past 555k, so the collection would not fit in a 1M-token context window and has to be trimmed or divided. These ratios are approximate, so the developer should pick the one matching the model's tokenizer and leave some margin.